**I run a few separate projects in Claude, one for a website launch and one for a newsletter. Is there any way for one of them to ask the other something, or are they completely walled off?**

They can talk to each other, in beta. Anthropic's Claude changelog announced on December 22, 2026 that a user who runs more than one project can let one project message their other projects. The announcement's illustration matches your setup closely: a project called Website launch asks a project called Newsletter a question and gets its answer back in the project chat. The changelog lists this under the Projects feature, for individual accounts on the Pro, Max, and Ultra plans in the Claude apps.